Lightspeed is the large enterprise that Anthropic's Intercom case study cites to show that Fin, Intercom's Claude-powered AI agent, can scale while maintaining quality. Using AI across its global support operations, Lightspeed achieved resolution rates of up to 65% with stable customer satisfaction scores. Its AI system was involved in 99% of conversations, which let support agents close 31% more conversations daily while reducing training time and costs to serve.